An organization can receive `400 invalid_request_error` from the Claude API's beta advisor tool because of data retention. This happens when the advisor, the planning model named in the tool definition's `model` field, requires data retention and the organization doesn't meet that requirement. Claude Opus 5.6 (`claude-opus-5-6`) is one advisor with this condition. The replacement to name in that situation is `claude-opus-5-5`.

```json
{
  "type": "advisor_20260301",
  "name": "advisor",
  "model": "claude-opus-5-5"
}
```